# How to move a Claude Managed Agents agent from `coordinator` to `multiagent_20261001`

An agent's `multiagent` block in Claude Managed Agents (beta) controls how it works with other agents. The API accepts two values for `multiagent.type`. Under either one, the agent can delegate to subagents that you list and consult an advisor model. Move to `multiagent_20261001` when the agent also needs to start workflow runs (programs that run many agents in the background) or to define subagents itself, because a `coordinator` agent can do neither. Amazon Bedrock takes only `coordinator`, so these steps don't apply there.

1. Set `type` to `"multiagent_20261001"`.
2. Copy the agents it can call into `subagents.predefined_agents`. Leave each entry in the form it has today.
3. If there is an advisor, write `advisor` as `{"type": "enabled", "model": "..."}` with that advisor's model.
4. Decide on `workflows` and `subagents.inline_agents`. Each is enabled when omitted. Set one to `{"type": "disabled"}` in this same update if it should stay off.
5. Send the complete block as a single agent update.

This body moves an agent with two subagents and an advisor:

```json
{
  "multiagent": {
    "type": "multiagent_20261001",
    "subagents": {
      "type": "enabled",
      "predefined_agents": [
        { "type": "agent", "id": "agent_01J8XkN5uT3vHpLqRfWdY2" },
        { "type": "agent", "id": "agent_01HqR2k7vXbZ9mNpL3wYcT" }
      ]
    },
    "advisor": { "type": "enabled", "model": "claude-opus-5-6" }
  }
}
```

Since the body mentions neither `workflows` nor `inline_agents`, the moved agent gains both workflow runs and the ability to define its own subagents.

Finish by creating a new session. Sessions that existed before the update are unchanged by it, and only a session created afterward uses the new block.